After a merger, two hotel groups share a room-rate analyzer in which Claude runs scripts on booking totals. One group reaches Claude through AWS and the other through Google Cloud, and the developer fears having to build a private sandbox for one side. The code execution tool, which lets Claude run Bash and Python and edit files in a sandboxed container, is stable on four platforms:

- Claude API
- Claude Platform on AWS
- Claude Models on Google Cloud (Anthropic managed)
- Microsoft Foundry (hosted on Anthropic)

Both groups are covered if they use those specific offerings, namely Claude Platform on AWS and the Anthropic-managed Claude Models on Google Cloud. One model has a shorter list: for Claude Mythos Preview (`claude-mythos-preview`), code execution is supported on the Claude API and Microsoft Foundry.